Three timing problems can sink a JWT in a Claude Platform Workload Identity Federation exchange: it claims to be issued later than now, it has already expired, or it was minted to last longer than the issuer permits. The first concerns `iat` and the second concerns `exp`; those two claims and `nbf` get 30 seconds of leeway for clock skew. The third is measured as `exp` minus `iat` against the issuer's maximum lifetime, a per-issuer setting in the Claude Console that defaults to 1 hour.